On a mobile app for home-server hobbyists, command results are tucked away to save screen space. Logs reveal that the Claude Fable 5.1 agent keeps printing config files so the user can "see" them, though nobody does.

Unless told that the interface collapses or hides tool output, Claude Fable 5.1 might run commands for display alone. Tell it with a turn-scoped system message: a `role: "system"` entry in `messages` with `clear_at: "next_user_message"`, which the Claude API clears once a later user message exists. The feature is in beta and needs the `mid-conversation-system-clear-at-2026-08-21` header. Each time you return tool output that the app hides, follow it with this note:

```text
Only you see that command's output — the user's terminal shows at most a few lines of it. If the user needs to read any of it, put it in your reply.
```